**I'm writing the provisioning checklist for hosts that will run self-hosted Claude Managed Agents workers. Anything needed on disk before the worker boots?**

Yes, the working directory. It has to exist before the worker starts, so a new host needs two steps: create the directory, and give write access to the user that the worker runs as.

The samples for this beta feature use `/workspace`. In the Python SDK you set the path with the `workdir` argument of `EnvironmentWorker`:

```python
worker = EnvironmentWorker(
    client,
    environment_id=environment_id,
    environment_key=environment_key,
    workdir="/workspace",
)
```

macOS hosts are an exception, because `mkdir` can't create `/workspace` on the read-only root volume. Create `~/workspace` there and pass the full path that `echo ~/workspace` prints.